When a Claude API request to delete an organization webhook endpoint fails with HTTP status 403, the place to look for a specific code is `error.details.error_code` in the response body. The code listed for the Delete Organization Webhook Endpoint method, which is in beta, is `sandbox_egress_restricted`. Error handling for this call should also allow for the general HTTP errors that every method is able to return.